Clients, matters, tasks, time tracking, calendar, documents, and billing are the seven parts of a law firm's workspace that one Claude marketplace listing says Claude can be connected to. Access to them is provided over MCP (Model Context Protocol). The plugin offering this is Referent, which its listing calls a "Legal AI Native CRM for law firms."